**I set the `auto` permission policy on my Claude Managed Agents tools, so calls should never stop for approval. Why am I seeing `evaluated_permission` of `"ask"`?**

The `auto` policy can still pause a call. An `agent.tool_use` or `agent.mcp_tool_use` event with `evaluated_permission == "ask"` means the tool call is on hold for your client's decision, and two situations produce it: the `always_ask` policy, and the `auto` policy when no determination was made.

Your stream loop needs a branch for this under either policy. In the Python SDK's beta sessions API, the check is:

```python
if (event.type == "agent.tool_use" or event.type == "agent.mcp_tool_use") and event.evaluated_permission == "ask":
    ...  # send a user.tool_confirmation event
```

Answer the pause with a `user.tool_confirmation` event whose `result` is `"allow"` or `"deny"`.